A sports-scores site runs a Python worker that polls its recap-writing agent over raw HTTP, without the SDK. The developer needs any single request abandoned after 30 seconds, yet the library's timeout setting sometimes lets calls run far longer.

For Claude Managed Agents events fetched by hand, `requests` and `httpx` timeouts reset whenever a byte arrives, so a hard deadline has to live in her own loop. The approach is to track `time.monotonic()` at the loop level and break or cancel when one request exceeds the time budget. A watchdog thread can do the cancelling, or `asyncio.wait_for()` can wrap an async httpx call:

```python
import asyncio, time

async def poll_once(http, url):
    # http: authenticated async httpx client
    # url: GET /v1/sessions/{id}/events
    started = time.monotonic()
    response = await asyncio.wait_for(http.get(url), 30)
    return response, time.monotonic() - started
```

Her loop calls `poll_once` and handles the timeout when the 30 seconds run out.